**`deniedMcpServers` and `allowedMcpServers` for the managed set**

`deniedMcpServers` is Claude Code's MCP denylist, and it applies to servers defined in `managed-mcp.json`, the administrator's fixed server file. A matching entry in either managed settings or user settings keeps that server from loading. The allowlist, `allowedMcpServers`, matters less for these servers: one needs an allowlist entry only if its definition uses `${VAR}` expansion somewhere outside `env`. The expansion-based exemption from the allowlist applies to servers with no expansion from v2.1.259 and to servers with expansion only in `env` from v2.1.305.